Preparing for customer conversations and writing personalized follow-ups are the jobs for which HubSpot's customer success managers use Claude. Centralizing campaign context and producing content faster fall to Claude projects and artifacts in the marketing team. For development work tied into the company's own infrastructure, HubSpot's engineers use Claude Code, with the Model Context Protocol (MCP) providing the connection.